`com.anthropic:anthropic-java-bedrock` is the Amazon Bedrock add-on for the Anthropic Java SDK, and it provides two backend classes. `BedrockMantleBackend` targets the `bedrock-mantle` endpoint. `BedrockBackend` targets the `InvokeModel` API on the `bedrock-runtime` endpoint. Either class can be created with `fromEnv()` or `builder()` and is passed to the client with `.backend()`.

```java
// bedrock-mantle endpoint
AnthropicClient mantleClient = AnthropicOkHttpClient.builder()
    .backend(BedrockMantleBackend.fromEnv())
    .build();

// InvokeModel API on bedrock-runtime
AnthropicClient runtimeClient = AnthropicOkHttpClient.builder()
    .backend(BedrockBackend.fromEnv())
    .build();
```